A proxy or gateway that looks for the Claude API key in `x-api-key` stops finding it once the Ruby SDK uses API version `2026-10-21`, because the key now travels in `Authorization`. A middleware lambda can move it back:

```ruby
send_x_api_key = lambda do |req, nxt|
  next nxt.call(req) unless req.headers["authorization"] == "Bearer #{api_key}"
  nxt.call(req.with(headers: {**req.headers.except("authorization"), "x-api-key" => api_key}))
end
```

The standard `Anthropic::Client` accepts this once, as `middleware: send_x_api_key` at construction. The AWS client does not: with `Anthropic::AWSClient`, supply `request_options: {middleware: send_x_api_key}` on each call.